Gabriel opens an interactive Claude Code session and sees a warning where he normally sees which claude.ai Project his usage is reported under. The wording of that startup line tells him what to fix.

If the line also says `ignored the invalid`, the value it names isn't valid, and Claude Code used the next source in its order of Project sources. Gabriel corrects the named value.

If the line starts with `No claude.ai Project for usage reports`, the value it names is neither a Project UUID nor a Project ID. He copies the ID again from the Project's address, taking the part after `/project/` and stopping before any question mark. For `https://claude.ai/project/4b1d7e2a-9c3f-4e8a-b6d1-2f5a7c9e0b13`, that is `4b1d7e2a-9c3f-4e8a-b6d1-2f5a7c9e0b13`.

When the line says to ask an administrator, Gabriel asks them to correct the value in managed settings or in the organization default.